**Q: During setup, Claude for Manufacturing asked what tolerances our shop can hold. Should I give the best we could hit on a good day?**

No. Step 7 of the plugin's `onboarding` skill, which sets the plugin up for one plant, tells Claude to ask for demonstrated capability rather than aspirational capability. The step builds the plant's capability profile from five things: materials, processes, size envelope, demonstrated tolerance capability and certifications held. The skill gives its reason directly: this profile is the basis on which work gets declined. Give the tolerances your plant has actually demonstrated, not the ones it hopes to reach.